**Datasheet: session budgets in Claude Managed Agents**

**Purpose.** A session budget is an optional hard limit on what one Managed Agents session may spend, measured at public list rates and set when the session is created.

**Status.** Beta, on every model that Managed Agents supports.

**Beta header.** Requests need `managed-agents-2026-04-01`.

**Platforms.**

| Platform | Managed Agents session budgets |
| --- | --- |
| Claude API | Beta |
| Claude Platform on AWS | Beta |
| Claude Models on Google Cloud (Anthropic managed) | Beta |

**API surface.** The feature exists in the Managed Agents API only. The Messages API has no session budgets; its counterpart is task budgets, and a developer building directly on the Messages API turns to those.

**Zero data retention (ZDR).** Not eligible. A session is a stateful resource, and its transcript persists until you delete it. One exception exists: self-hosted Managed Agents under Legacy ZDR.

**HIPAA.** Not eligible. The status covers every Managed Agents sub-feature, and session budgets are one of them.

**Endpoints to which the data-handling status applies.**

* `/v1/agents`
* `/v1/sessions`
* `/v1/environments`

**Minimal call, Python SDK.** The amount is a string of US cents, so this session is capped at $1.25:

```python
session = client.beta.sessions.create(
    agent=agent.id,
    environment_id=environment.id,
    budget={
        "type": "limit",
        "max_list_cost": {"amount": "125", "currency": "USD"},
    },
)
```